**The Channel instructions field in Claude Tag**

**Channel instructions** is a field on a Slack channel's Configure page in Claude Tag. It holds the standing guidance that makes Claude answer from a runbook, the team's own collection of settled answers. Using the field requires no connection to an outside app, and a short runbook can be placed in it whole. The instruction saved there reaches every new session in the channel.